**A 100 MB file as a slash command test input**

To see how a Claude Code slash command reacts to an oversized input, a tester can generate a 100 MB file and pass it to the command:

```bash
dd if=/dev/zero of=/tmp/large-file.bin bs=1M count=100
> /my-command /tmp/large-file.bin
```

Truncating the content or showing a warning may both count as reasonable outcomes. Earlier steps in the same run try a single file, a non-existent file (where errors should be handled gracefully) and a pair of files, and every test file is removed at the end. This is the procedure for Level 5, File Reference Testing, in the command-development skill's testing-strategies reference (plugin-dev plugin).